**One question in, one ranked list out**

When a retrieval-augmented generation (RAG) system has both a semantic index (`VectorIndex`) and a keyword index (`BM25Index`), a user's question produces two separate result sets. Something has to pass the question to both, gather their answers, and turn them into a single ranking. In the Python multi-index pipeline taught in Claude Academy's course on Claude with Google Cloud's Vertex AI, that job belongs to the `Retriever` class, which holds the indexes it coordinates:

```python
class Retriever:
    def __init__(self, *indexes):
        self._indexes = list(indexes)
```